A value such as `vlt_011CZkZDLs7fYzm1hXNPeRjv`, beginning with `vlt_`, is how a vault's identifier looks in the sample output of the beta Claude API call `GET /v1/vaults/{vault_id}`. Vaults hold credentials for agents in Claude Managed Agents sessions. That prefixed string sits in the `id` field. In the same Retrieve a Vault sample, the string `"vault"` is the value of `type`, and `null` is the value of `archived_at`.